**Q: How long does the M&A part of the corporate-legal setup take, and what will it ask me?**

Expect about 4–6 minutes. The M&A module is Part 2M of the cold-start-interview skill, the modular setup interview for the corporate-legal plugin in Anthropic's claude-for-legal repository. It runs only if you chose M&A as one of your active modules.

The module has five parts: deal posture, diligence structure, issues memo format, sell-side specifics (asked only if you work sell-side), and closing checklist and deal team briefing. Your answers are written to the `## M&A` section of the plugin config, which is the file `~/.claude/plugins/config/claude-for-legal/corporate-legal/CLAUDE.md`. You start the interview with:

```
/corporate-legal:cold-start-interview
```